A contract developer has inherited a Windows video app for a tutoring company. Its caption class compiles, yet none of its handlers ever run, and he wants to know which events have to be wired to it.

The Zoom plugin in anthropics/knowledge-work-plugins shows the wiring in its Zoom Video SDK for Windows live transcription example. The delegate, a class derived from `IZoomVideoSDKDelegate`, overrides four callbacks and forwards each one to `TranscriptionManager`, the example's class that holds the transcription logic:

```cpp
void onLiveTranscriptionStatus(ZoomVideoSDKLiveTranscriptionStatus status) override {
    m_transcription->OnStatusChanged(status);
}
void onLiveTranscriptionMsgInfoReceived(ILiveTranscriptionMessageInfo* info) override {
    m_transcription->OnMessageReceived(info);
}
void onOriginalLanguageMsgReceived(ILiveTranscriptionMessageInfo* info) override {
    m_transcription->OnOriginalLanguageReceived(info);
}
void onLiveTranscriptionMsgError(ILiveTranscriptionLanguage* spoken,
                                  ILiveTranscriptionLanguage* transcript) override {
    m_transcription->OnError(spoken, transcript);
}
```

In order, these carry status changes, caption messages, the original-language text before translation, and errors reported with the spoken and transcript languages.